Users of a podcast-research dashboard can bookmark their place in a long list fetched from the Claude API. The bookmark stores only the position token. A user who saved it while viewing one sort direction reopens it after flipping to the other, and the developer considers editing the token to compensate.

That token is the `page` cursor, and it is opaque: it comes from a previous response and is passed back as received. On list endpoints that support sorting, the `order` query parameter takes `asc` or `desc`, and a cursor is valid only with the `order` it was created with. A cursor from an `order=desc` request cannot be reused with `order=asc`.

The dashboard should store `order` next to the cursor and send the two together. When the user changes direction, it should drop the cursor and request the list again without `page`.